**Q: Do I need to add `thinking: {type: "adaptive"}` to switch reasoning on for Claude Opus 5 or the Sonnet 5 models? And can I read the full reasoning?**

No opt-in is needed. On Claude Opus 5 and Claude Sonnet 5, a Claude API request that omits the `thinking` parameter runs adaptive thinking, and adaptive thinking is on by default on Claude Sonnet 5.5 as well. For Claude Opus 5, sending `{type: "adaptive"}` is equivalent to leaving the parameter out, so adding it only makes the choice explicit.

On the second question, Claude Opus 5 never returns raw thinking tokens. What you can adjust on that model is effort, which offers the full ladder up through `max`.